A freelance developer named Tomás dreads setup wizards that ask forty questions and leave him unsure which answers mattered. He wants an agent that summarizes a client's support tickets, and he wants each thing he says to change the result.

The launch-your-agent skill for Claude Code treats its founder interview as a mapping exercise rather than a form. Every answer locks in one or more decisions about Claude Managed Agents primitives, the configurable building blocks such as the agent, its tools and its schedule. What Tomás says about the job shapes the agent's `name`, `system` and `model`. What he says about timing picks an on-demand session, a scheduled deployment or a run triggered by an app.

The output is a build sheet: `build-sheet.json` plus human-readable files. Together they fully determine the configuration, from what "done" looks like to what the agent is allowed to touch.